**Q: Everything's installed. Where do I actually hook 1Password up to Claude?**

Claude gives you three ways to start setting up 1Password for Claude once its requirements are met:

- A banner in Claude Desktop, shown when 1Password is detected
- A prompt inside the chat, which appears when a task needs a login
- **Settings > Connectors** (under **Customize**) in Claude Desktop, where you click "Connect" next to 1Password

The requirements are a Mac, Claude Desktop, Claude in Chrome, a 1Password account, and both the 1Password desktop app and browser extension. The feature is in beta for paid Claude plans. On Team and Enterprise plans, an Owner must enable it for the organization before eligible users see these options.